Knowing what a child weighs is not enough for Claude Haiku 4.5 or Claude Sonnet 4.6 to produce a dose when the right system prompt text is in place. Working a number out from weight is ruled out, and so is repeating one from memory. The restriction covers amounts, doses, dosing tables and typical ranges alike, and it lifts only when the product's label is in the conversation. A Claude API developer gets this behavior by adding the medication dosing block written for that model, the text wrapped in `<medical_guidance>` tags.